Freelance developer Ines keeps a sticky note with three questions to ask before accepting that Claude Code is done: is everything finished, are errors left, does anything need follow-up?

One prompt hook (`type: "prompt"`) on the `Stop` event can ask all three. A Claude model evaluates the prompt, with `$ARGUMENTS` standing for the hook input JSON:

```json
{
  "hooks": {
    "Stop": [
      {
        "hooks": [
          {
            "type": "prompt",
            "prompt": "You are evaluating whether Claude should stop working. Context: $ARGUMENTS\n\nAnalyze the conversation and determine if:\n1. All user-requested tasks are complete\n2. Any errors need to be addressed\n3. Follow-up work is needed\n\nRespond with JSON: {\"ok\": true} to allow stopping, or {\"ok\": false, \"reason\": \"your explanation\"} to continue working.",
            "timeout": 30
          }
        ]
      }
    ]
  }
}
```

If the model returns `"ok": false` because Claude should not stop yet, Claude receives the reason and continues working. `SubagentStop` hooks use the same format to evaluate whether a subagent should stop.